A Bedrock account whose first Claude usage there fell in September 2026 will get a 400 when it sends edited conversation history, because the cutoff is August 31, 2026, inclusive. The same date applies to Vertex projects. Accounts and projects that began before it face an uncertain result, as does edited history in general on this model, Claude Fable 5.1 (`claude-fable-5-1`). Enforcement scope is set model by model, so other models can differ.